A person reviewing a suggested fix from the Claude Security plugin for Claude Code can see, at the top of the patch file itself, which finding it addresses, the trust label, the evidence behind each of the three claims and the command that applies it. A coverage notice joins them if the `untested` flag is true. This information sits in `#`-comment lines before the first `diff --git` line, so `git apply` skips it. Below the comments comes git's own diff from `F<n>.diff`, and the combined file is called `F<n>.patch`.